# Retrospective: the week we nearly ran ahead of our EFS setup

**Context.** Our team sells a support tool that runs on Claude Models on Google Cloud (Anthropic managed), and we are preparing to offer Enterprise Frontier Safeguards (EFS) to our customers. The rules we ran into apply equally on Claude Platform on AWS.

**What went as intended.** Setup on these platforms starts with two steps in a fixed order. An admin accepts the terms through the Verification Portal, and the company then asks its Anthropic account team for the rest of the setup steps. Our admin finished the first step on Monday, and we wrote to the account team that afternoon.

**Near miss 1: treating accepted terms as a green light.** An engineer scheduled the remaining setup work for Tuesday. We moved it, because those steps begin only after the account team confirms that our organization can offer EFS to its customers. Accepting the terms does not replace that confirmation.

**Near miss 2: a test user profile.** Our design uses one user profile for the whole application. A teammate proposed creating a profile early to try the call. With that design, the account team has to be asked before any user profiles are created, so we held off and added the question to our thread.

**Near miss 3: a helpful customer.** One customer wanted its own bucket and key and offered to create them right away. We asked them to wait. The company that offers EFS gets the steps from its account team before the customer creates anything.

**Changes we made.** Our tracker now marks the remaining setup, profile creation, and customer bucket work as blocked until the matching reply from the account team arrives.